Subagents in the Claude Agent SDK are separate agent instances that the main agent of an application can spawn to handle focused subtasks. They serve three purposes. A subagent isolates context by working in its own conversation, several subagents can run analyses in parallel, and each one can follow specialized instructions. Those instructions belong to the subagent, so applying them adds nothing to the main agent's prompt.